# Runbook: disabling and restoring a Claude Desktop configuration

The configuration document that the Admin API serves for a Claude Desktop deployment has a `status` field with two values, `active` and `disabled`. Read this before changing it.

## What disabling does

Writing `status` as `disabled` stops the configuration from being served to users' apps. They are treated as though no configuration had ever been saved.

- **Apps that are running** continue without interruption.
- **At the next launch**, the app shows a **Restart required** prompt. Its **Restart** button puts the device back on standard Claude Desktop, with the user signed out.
- **New sign-ins** remain in standard Claude Desktop as well.

## Who is told

A write that changes `status` triggers an email alert to owners, and the alert gives the ID (`apikey_…`) of the key that made it. The same alert goes out for writes that change where apps connect or sign in, or what can run on users' devices. Apps pick up changes written by API just as they pick up changes saved in the admin console.

## How monitoring notices it

A job that watches `checksum` won't cover this event, since that digest is computed from `config` and `group_settings` and excludes `status`. Watch `version`, which increases with every change.

## Restoring service

1. Either send an Admin API write to `https://api.anthropic.com/v1/organizations/desktop_config` with `status` set to `active`, or open **Organization settings > Desktop 3P > Connection** and click **Turn on** in the banner.
2. Tell users who clicked **Restart** during the disabled period that they need to sign in again.